**Sponsorship for a proposed MCP working group**

Sponsorship is a requirement for forming a working group in the Model Context Protocol (MCP) project. It applies both to the proposed group and to its Leads, the people who provide the group's operational leadership. Proposers ask for sponsorship on Discord, either in the channel closest to the topic or in the `#wg-ig-group-creation` channel.